**Worked example: scopes for a Zoom Rooms signage updater**

A developer is building an app that refreshes Zoom Rooms Digital Signage. It uploads a video, places it in a playlist, changes the playlist's published rooms and then reads back the result. The scopes come from the Zoom Rooms Content table of the granular OAuth scopes reference in the Zoom plugin for Claude (anthropics/knowledge-work-plugins), which matches each API endpoint to a permission string called a granular scope.

**Step 1: upload the video.** The endpoint "Add a digital signage image or video" is listed with `zoom_rooms:write:digital_signage_library_contents:admin`. That scope also covers adding a digital signage URL, updating an image or video file, updating a content item's attributes and deleting a content item.

**Step 2: change the playlist.** "Update Digital Signage library playlist content items" is listed with `zoom_rooms:write:digital_signage_library_playlists:admin`. Adding, updating and deleting a playlist use it too.

**Step 3: change the published rooms.** "Update Digital Signage library playlist published rooms" takes the same playlist write scope, so the list does not grow.

**Step 4: check the result.** Listing playlists, getting a playlist, getting its content items and listing its published rooms all use `zoom_rooms:read:digital_signage_library_playlists:admin`.

The four steps yield three scopes:

```
zoom_rooms:write:digital_signage_library_contents:admin
zoom_rooms:write:digital_signage_library_playlists:admin
zoom_rooms:read:digital_signage_library_playlists:admin
```

Each of the three is also listed in a `:master` form. Steps 2 and 3 are updates, yet no scope in the list has an `update` action. The reference gives Digital Signage library endpoints only `read` and `write` actions under Zoom Rooms Content, placing add, update and delete operations under `write`.